**Up to 40 Redshift statements in one transaction**

Several SQL statements, 40 at most, can be submitted together to the Amazon Redshift Data API and executed in one transaction. Each gets its own ID, formed by appending `:1`, `:2` and so on to the parent ID, and these are listed under `SubStatements[]` when `DescribeStatement` is asked about the parent. Results are read by handing a sub-statement's ID, rather than the parent's, to `GetStatementResult`. The action behind this, per the redshift plugin in Anthropic's claude-tag-plugins repository, is `BatchExecuteStatement`, which receives the connection fields and a `Sqls` array:

```json
"Sqls": ["CREATE TEMP TABLE tmp AS SELECT 1", "SELECT * FROM tmp"]
```